launch-your-agent, Anthropic's Claude Code skill for building on Claude Managed Agents, works through a sequence of steps with a founder. It interviews the founder about what they want to build and scopes a v0. It then launches that v0 in the founder's own account, grades it against the founder's own definition of done, and iterates. If the agent should run on a clock, the skill puts it on a scheduled deployment. Everything bigger than the v0 is laid out as an explicit v1/v2 plan.